To find out how many web fetches or web searches a Claude API request performed, read the response's `usage` object, the same place where input and output tokens appear. The example below shows a single use of the web fetch tool:

```json
{
  "usage": {
    "input_tokens": 25039,
    "output_tokens": 931,
    "cache_read_input_tokens": 0,
    "cache_creation_input_tokens": 0,
    "server_tool_use": {
      "web_fetch_requests": 1
    }
  }
}
```

A single search would appear as `"web_search_requests": 1`. Both counters sit inside the nested `server_tool_use` object.